**Troubleshooting: a Skill is missing in a Claude for M365 add-in**

*Symptom.* You enabled a Skill (a reusable task recipe) in your Claude settings, but it doesn't show up when you type `/` in the sidebar of Claude for Excel, PowerPoint, Word, or Outlook.

*Check 1: How is the add-in connected?* Skills enabled in your Claude settings are available in all Claude for M365 add-ins when you sign in with your Claude account directly. They aren't available when the add-in connects through a third-party platform such as Amazon Bedrock, Google Cloud Vertex AI, Microsoft Foundry, or an LLM gateway. On those connections, three kinds of skills remain usable:

- built-in skills
- skills your admin provides
- skills you upload

So a user on Microsoft Foundry who misses a Skill from Claude settings works with one of these three kinds instead.

*Check 2: Is the Skill relevant to this app?* The `/` list shows the Skills available for the app you are in. Skills that aren't relevant to the current app are excluded from it, so a missing entry can be expected behavior even with direct sign-in. When the Skill is listed, select it to invoke it.

*Related symptom: the connectors aren't the ones you expected.* The connection method matters here too. Connectors link external tools to Claude, and on a third-party platform they are the MCP servers your admin configures. Ask your admin which servers are set up.